# How to resubmit a refused or dropped prompt from a Claude Code mod

After a user stops a running turn in Claude Code, a mod's calls that start new work are refused until the user's next input. Nothing queues or repeats those calls, so the mod retries them itself from a `turn.complete` hook. These steps do that for `$.prompt.submit` in JavaScript, where `$` is the mods API.

**1. Recognize the two retryable outcomes.** Keep the arguments when the result or error contains `the session was stopped and nobody has sent input since` (the call was refused) or `was removed from the queue before it ran` (the prompt left the queue without running).

**2. Declare the wrapper and its variable above `register`.** Validation refuses `$` passed to a function declared inside the mod's `register` function.

```javascript
let pendingText = null

async function submitPrompt($, text) {
  let reason
  try {
    const result = await $.prompt.submit({ text })
    reason = result?.drop ?? ''
  } catch (error) {
    reason = String(error?.message ?? error)
  }
  if (reason.includes('the session was stopped and nobody has sent input since') ||
      reason.includes('was removed from the queue before it ran')) {
    pendingText = text
  }
}
```

**3. Add the retry hook inside `register`.**

```javascript
on('turn.complete', async ($, e, next) => {
  if (pendingText !== null) {
    const text = pendingText
    pendingText = null
    submitPrompt($, text)
  }
  return next(e)
})
```

Clearing `pendingText` first keeps a second run of the hook from sending the same text. The retry has no `await`, since the hook would otherwise stay open until the new turn starts.

**4. Call `submitPrompt` from the background job** wherever it used to call `$.prompt.submit`.

An early retry can fail too. `turn.complete` can fire for the interrupted turn itself and for a subagent's turn before the user sends anything, and a call made then is refused again. The wrapper stores the text once more, and a later `turn.complete` picks it up.